Mentioning @Claude in a Slack thread brings Claude into that discussion. It uses the conversation's context to write a draft reply, which the person who mentioned it gets to look over before it is shared. Anthropic listed this on October 1, 2025 as one of three ways to use Claude in Slack, alongside direct messages and the AI assistant panel, under the name thread participation.